**Building an inventory page for Claude Managed Agents: all agents, each one's revision history, and all sessions. Which endpoints feed it?**

Three `GET` calls cover the page:

```
GET /v1/agents                        ListAgents
GET /v1/agents/{agent_id}/versions    ListAgentVersions
GET /v1/sessions                      ListSessions
```

The API's word for a revision is a version, and versions are listed per agent, so ListAgentVersions needs an `agent_id`. ListSessions is paginated, which means your page has to fetch results page by page.

The Python and TypeScript equivalents are `client.beta.agents.list`, `client.beta.agents.versions.list` and `client.beta.sessions.list`. In Go, call `client.Beta.Agents.List`, `client.Beta.Agents.Versions.List` and `client.Beta.Sessions.List`. All three endpoints belong to the Managed Agents beta and require `anthropic-beta: managed-agents-2026-04-01`, which the SDKs attach on their own.